**Q: Is there a short checklist for handling permissions in my own Zoom integration backend?**

Yes. The partner-built Zoom plugin in Anthropic's knowledge-work-plugins GitHub repository includes an authorization-patterns reference that lists six best practices:

1. **Validate upfront**: check all permissions before starting a chain of API calls.
2. **Fail fast**: return clear error messages with the required scopes.
3. **Graceful degradation**: skip optional steps rather than fail entirely.
4. **Audit logging**: log all authorization decisions.
5. **Principle of least privilege**: request only needed scopes.
6. **Token caching**: cache token info to avoid repeated validation calls.

Scopes are the permissions an OAuth token carries, such as `meeting:read`. The reference notes that its patterns show how to structure authorization logic in your own application and are not Zoom's internal authorization mechanisms.